Anything able to reach the port can use the standalone proxy of Anthropic's Sandbox Runtime (srt) once it binds a non-loopback address, since its listener has no authentication. Binding such an address, or an empty host like `:PORT`, is refused at start-up without an extra flag, and with the flag a warning goes to stderr. That flag is `--listen-any-interface`. It widens `srt-proxy`'s development-and-test option `--listen <host:port>`, which otherwise takes only `127.0.0.0/8`, `[::1]` or `localhost`. A socket passed with `--listen-fd` belongs to the host and is unaffected.

```sh
srt-proxy --listen <host:port> --listen-any-interface --decider-fd 5
```